**What is the database step doing while Helm sits there?**

During a rollback of a library's book-recommendation agents, the terminal running `helm upgrade` shows no progress, and the developer wants to see the database change underway.

In self-hosted Claude Managed Agents on Kubernetes, that change is the migration, and it runs as a Job named after the server's Deployment. Store the name in `$server`, then query the log and the Job's status from that same terminal:

```bash
server=$(kubectl -n cma-server get deployment -l anthropic.com/role=server -o jsonpath='{.items[*].metadata.name}')
kubectl -n cma-server logs job/$server-migrate
kubectl -n cma-server get job $server-migrate
```

Timing matters for the log command. The migration log can disappear when the Job stops retrying, so in an upgrade or a rollback it should be read while `helm upgrade` is still waiting.